# Worked example: two tasks in Slack with Claude Tag

Priya normally uses Claude Code in her terminal, with one tab per task. Today she works through Claude Tag, where tagging `@Claude` in a Slack thread with a task starts a session.

**Starting both tasks.** She wants a flaky test fixed and a changelog drafted. Each Slack thread is its own session with its own sandbox, so she opens two threads, as she would open two terminal tabs.

```text
Thread 1: @Claude find out why the checkout test is flaky
Thread 2: @Claude draft a changelog for this week's work
```

**Picking a model.** Both sessions start on the default model that an admin set for the channel, which is what replaces the `/model` command. Priya decides that the flaky test needs another model and switches models within thread 1.

**Speeding one up.** Where she would type `/fast` in the terminal, she posts this in thread 2:

```text
@Claude !fast
```

An Owner in her organization has already allowed fast mode, which the command requires. It turns on fast mode for thread 2 alone.

**Following up.** She replies in thread 1 with a stack trace. Every reply in a thread continues that thread's session, so she has no `--continue` or `/resume` to run. The session stays attached to the thread where it started.

**Coming back later.** Priya leaves, and after a quiet period the sandbox for thread 1 is released. The conversation remains in the Slack thread. When she replies again, the session continues, which holds for as long as the session is kept.